**What to call an Anthropic SDK instance in a Claude quickstart**

A contributor who creates an Anthropic SDK instance anywhere in the anthropics/claude-quickstarts repository has one name to use for it. Whether the code sits in a source file or appears as a snippet in a README or guide, the CLAUDE.md development guide asks for the same variable name across all quickstarts: `client`. In Python and in TypeScript respectively, that looks like this:

```python
client = Anthropic()
```

```typescript
const client = new Anthropic();
```